**Quick conversions, please: tokens to words for Claude context windows.**

The answer depends on the tokenizer, the component that splits text into tokens. These are the rough figures:

- **1M tokens, current tokenizer (introduced with Claude Opus 4.7):** about 555k words, or 2.5M Unicode characters.
- **1M tokens, models before Claude Opus 4.7:** about 750k words.
- **200k tokens:** roughly 150k words.

For a 1M-token model on the current tokenizer, such as Claude Sonnet 5.5, plan around 555k words. By that estimate a 400k-word collection fits, while a 600k-word one would not, even though it sits under the older 750k figure. All of these numbers are approximations.